**`compact_20260112`**

`compact_20260112` is the identifier of server-side compaction on the Claude API, the feature that summarizes a conversation nearing the context limit and continues from the summary. It goes with the beta header `compact-2026-01-12`. Both values are given in the Claude Cookbook notebook on context engineering published March 20, 2026. The identifier writes its date without separators after an underscore, while the header uses hyphens throughout.